**Q: Did Rakuten do anything with Claude Managed Agents beyond its engineering teams? I'm curious how employees actually reach the agents and how long rollout took.**

It did. When Anthropic released Claude Managed Agents, Rakuten shipped enterprise agents across product, sales, marketing and finance, according to Anthropic's Rakuten case study. The agents plug into Slack and Teams. An employee assigns a task and gets back a deliverable such as a spreadsheet, slides or an app.

Rollout took days rather than months: Rakuten deployed each specialist agent within a week. Yusuke Kaji, Rakuten's General Manager of AI for Business, stated the same timeline, saying, "We deploy each specialist agent within a week."